An office administrator finds it tedious to confirm every click during a long task, while her colleague in the same office wants tighter control over which sites get touched at all.

Claude in Chrome offers a setting for each of them. If the administrator chooses, Claude can work through a task without asking her to approve each step. Guardrails remain: before Claude acts on a page, a separate safety check reviews the action for risk and for instructions hidden by the site, and it surfaces anything that seems off to her.

Her colleague can switch to Permissions Mode instead. In that mode, he grants access one site at a time.